Getting a contract in front of Claude for review doesn't have to involve browsing Google Drive through the chat bar's (+) button. A person who has the agreement as a file can drag it into the chat box area and drop it there. If the agreement is a Google Doc, they can include its link in the text of their prompt instead. These two methods, drag and drop and a pasted Google Doc link, are the alternatives to browsing Drive.